If other Claude Code plugins depend on yours with a version range like `^2.0`, those ranges need a way to resolve to one of your releases. For a git-backed plugin, Claude Code resolves such a constraint by looking at the repository where your plugin is hosted. Your job as maintainer is to mark each release there with a git tag, since tags are what the constraint is matched against.